**I maintain an allowlist of model IDs in our config. Exactly which IDs should be marked as supporting programmatic tool calling, where Claude's code invokes our tools?**

Mark these 19:

`claude-fable-5-2`, `claude-mythos-5-2`, `claude-fable-5-1`, `claude-mythos-5-1`, `claude-fable-5`, `claude-mythos-5`, `claude-mythos-preview`, `claude-opus-5-6`, `claude-opus-5-5`, `claude-opus-5`, `claude-sonnet-5-6`, `claude-sonnet-5-5`, `claude-sonnet-5`, `claude-haiku-5-5`, `claude-opus-4-8`, `claude-opus-4-7`, `claude-opus-4-6`, `claude-sonnet-4-6` and `claude-opus-4-5-20251101`.

Leave Claude Haiku 4.5 off. It will accept the `code_execution_20260120` tool version and later ones, which can make it look compatible, but it has no support for programmatic tool calling. The only Haiku model on the list is `claude-haiku-5-5`. Every request also needs the code execution tool at `code_execution_20260120` or later.